On Monday morning, a computer science student named Mateo restarts his laptop and finds that the classroom polling app he was testing in Zoom on Friday no longer loads. He changed no code over the weekend, but the public address pointing to his machine is different.

Mateo uses the free tier of ngrok for local development. According to the zoom-apps-sdk skill in the partner-built Zoom plugin (anthropics/knowledge-work-plugins), free ngrok URLs change on restart. Each time that happens, the new URL must be entered in 4 places in the Zoom Marketplace:

1. Home URL
2. Redirect URL
3. OAuth Allow List
4. Domain Allow List

For developers who want to avoid repeating these edits, the skill suggests considering a paid ngrok plan, which gives a stable subdomain.